**Preparing outside text for a `tool_result` block (Python)**

An email or ticket from an outside party needs one transformation before it goes into a Claude API `tool_result` block: each `<` becomes `&lt;` and each `>` becomes `&gt;`. Content that has to reach Claude unchanged is the exception, and source code that Claude is editing is a typical case. The transformation is called escaping angle brackets. This Python line applies it to `email_body`, a string holding an outside email:

```python
safe_body = email_body.replace("<", "&lt;").replace(">", "&gt;")
```